A developer builds an assistant that answers tenants' questions from a stack of lease agreements. Property managers like the answers but keep asking the same thing: which clause says that? Each time, someone has to reopen the lease and search by hand.

Citations, a stable feature of the Claude API, addresses this. It grounds Claude's responses in source documents that the developer supplies and returns the exact passages supporting each claim. The developer sends each lease as a `document` block in a Messages API request and sets `citations.enabled=true` on it. Claude's answer then comes back with references to specific locations in those leases. The managers can use the passages to verify an answer, and the app can display them to tenants as sources beside the text.